**Publishing straight from a Windows share without copying files**

A Windows user who keeps artifact files on `\\server\share` will see Claude Code refuse them with `Not published: that file is on a network share` until the share is mapped to a drive letter and supplied at startup. Timing matters, since the in-session `/add-dir` command doesn't lift the refusal. In PowerShell, create the mapping with `net use`, then start Claude Code with the launch flag `--add-dir`:

```powershell
net use Z: \\server\share
claude --add-dir Z:\
```